**Design note: which email values belong in the settings file of self-hosted Claude Managed Agents**

Risk detection alerts from a self-hosted Claude Managed Agents server draw on values kept in two places. The settings file holds everything except the SMTP password, and the password goes in the server's environment.

The file needs a `mail` section that describes the SMTP server and a `console.url` value:

```yaml
mail:
  host: smtp.example.com
  from: cma-server@example.com
  recipients:
    - alerts@example.com
  username: mailer
console:
  url: https://cma.example.com
```

All the addresses under `recipients` receive every email, and each recipient can see the others, so choose the list with that in mind. The links in the emails point to the address in `console.url`.

The password for `mailer` is supplied as the environment variable `CMA_MAIL__PASSWORD`. For an SMTP server that asks for no sign-in, delete the `username` line and leave the password unset.

**Merge into existing sections**

Pasting this block at the end of a file can create duplicate keys, and two kinds of duplicate cause trouble in different ways.

- A settings file with two `console` sections stops the server from starting. When the file already has a `console` section, add `url` inside it.
- On Kubernetes, the settings go under `config` in the `server` block that your values file already has. If you write a second `server` block, Helm keeps only the last one and reports no error, so the earlier block's values are dropped silently.

**Edit the right file**

A deployment that uses the quickstart's mock sign-in provider reads its settings from `compose.config.oidc.yaml`, so the `mail` section and `console.url` go there.